Returning to Claude Code after a long break, a bioinformatics researcher presses the shortcut that used to open the conversation transcript. A search through earlier input appears instead, and she assumes something is broken.

The key was reassigned across two releases. Claude Code 1.0.113 moved the keybinding for toggling the transcript from Ctrl+R to Ctrl+O. Version 1.0.117 then gave Ctrl-R a new job: history search, which recalls previous commands the way bash and zsh do. The 2.0.0 release notes list "Ctrl-R to search history" again.

After those releases, she presses Ctrl+O for the transcript and Ctrl-R to find something she entered before. If her old habits include piping text into an interactive session, she should know that 1.0.113 also deprecated piped input in interactive mode.